A hobbyist automating chores on his home server wrote a handler for each of the five message kinds he knew about, plus a fallback that crashes on anything else. Now and then the fallback fires and kills a run that was going fine.

The Claude Agent SDK's five core types (`SystemMessage`, `AssistantMessage`, `UserMessage`, `StreamEvent` and `ResultMessage`) cover the full agent loop lifecycle, but they are not the only things in the stream. Both the Python and TypeScript SDKs also yield observability events, for example rate-limit status and task notifications. These events are not required to drive the loop.

His fallback should log or skip unrecognized messages instead of raising an error. If he later wants a status display on the server, he can add handlers for the rate-limit and task events while leaving the core logic unchanged.